**Q: P2P test steps in the finance plugin's sox-testing skill?**

There are five. For Procure to Pay, the procurement and accounts payable cycle, the sox-testing skill in Anthropic's knowledge-work-plugins finance plugin gives this template:

- Verify purchase order approval and authorization limits.
- Confirm the three-way match of PO, receipt and invoice.
- Test vendor master data change controls.
- Verify payment approval and segregation of duties.
- Test duplicate payment prevention controls.

The control area argument can be written as `procure-to-pay` or `p2p`. Following the skill's usage pattern of `/sox <control-area> <period>`, a request for the fourth quarter of 2024 looks like this:

```
/sox p2p 2024-Q4
```